Effort on Claude Sonnet 5.5 (`output_config.effort` in the Messages API, the control for token spending) should start at `high` unless the workload is agentic or latency-sensitive. For agentic coding and multistep tool use, begin with `medium` on well-specified tasks and move to `high` for harder or longer ones. Chat and other latency-sensitive work begins at `medium` or `low`. Use `xhigh` or `max` only where evals show a quality gain.